**A conversation about Claude Cowork between a sales manager and an IT lead**

**Manager:** I want my reps using Claude Cowork to hand work off to Claude. The first thing I care about is call prep.

**IT lead:** Sales teams can use Cowork to research any account before the first call. The example task for that is account research. A rep gets a one-page brief covering what changed at the account and where we fit.

**Manager:** That covers the first call. What about seeing how an account is doing?

**IT lead:** That is a different example task, account tracking. It reports the health of an account as green, yellow, or red, and it comes with this week's two moves.

**Manager:** So research gives me a single page on changes and fit, and tracking gives me a color and two moves.

**IT lead:** Correct. Other departments have asked me about Cowork as well, which is why I am treating this as a rollout to the whole organization.

**Manager:** Who else wants it?

**IT lead:** Marketing ops and legal. Marketing ops can use Cowork to run a weekly review that preps itself. The legal team can use it to answer fast questions on past decisions.

**Manager:** What do you need to do before we can move?

**IT lead:** Admins and IT teams bringing Cowork to an organization are advised to start with the enterprise admin guide and the rollout playbook, so I am reading those two first.